Ingrid built a plugin for her colleagues and wants to know how many separate sessions used it yesterday. Her script crashed on a row where the count was null.

In the Claude platform's beta organization Analytics API, two objects each cover a single plugin on a given day. `BetaAnalyticsPluginClaudeCodeMetrics` holds Claude Code activity, and `BetaAnalyticsPluginCoworkMetrics` holds Cowork activity. Both have the same field:

```
distinct_session_plugin_used_count: number or null
```

In the first object it counts distinct Claude Code sessions in which the plugin was invoked, and in the second it counts distinct Cowork sessions. The field is null on aggregated rows where a distinct count cannot be computed. Ingrid's script should treat null as "not computed" and avoid recording it as zero sessions.